**Resend or restart: recovering an MCP skill**

Two quick actions cover two problems with skills from Model Context Protocol (MCP) servers in Claude Code. Sending the command a second time is the fix when Claude read your skill command as plain text or when the reply was `Unknown command`. Restarting Claude Code is the fix when a prompt contains the text `Claude Code could not read whether your organization limits this connector`.